A research assistant at a small clinic has phoned a missing participant twice, both times at noon, with no answer. He asks what else he could try.

The clinical-trial-protocol skill in Anthropic's anthropics/healthcare repository lists the contact methods that Claude writes into subsection 7.3 of a draft protocol, which covers participants lost to follow-up (those who miss visits and cannot be reached). Phone calls come with the note to call multiple times and at different times of day. Certified mail is another route. Email is allowed if the IRB (institutional review board) permits it, and text messages if permitted. The participant's emergency contact person can be approached, per consent. Staff can also query site staff or coordinators and check medical records for recent visits.

The skill asks for at least 3 documented attempts via different methods.